# Worked Example: Mapping a Webinar and Signage Tool to Zoom Classic Scopes

A developer is planning a Zoom integration with three features. To match each feature to a classic OAuth scope (a named permission with associated APIs), the developer uses the scope reference in the oauth skill of the Zoom plugin for Claude, found in anthropics/knowledge-work-plugins.

**Feature 1: summarize finished webinars.** The summary needs webinar details, participants, poll results, Q&A and survey responses. Reports for all five of these webinar topics are associated with `report:read:admin`, so a single scope entry covers the feature.

**Feature 2: show current rooms and their signage.** This screen only displays information. The scope `room:read:admin`, "View all users' Zoom Rooms information", consists entirely of Get and List APIs. Among them are List Zoom Rooms, Get Zoom Room profile, Get Zoom Room settings, List Zoom Room locations, List Zoom Room devices, List device profiles, List Digital Signage content items, List Digital Signage library playlists and Get Zoom Rooms virtual controller URL.

**Feature 3: edit signage for sub accounts.** Editing is outside the list for `room:read:admin`, which has no add, update or delete operation. For sub accounts, the developer turns to `room:master`, the scope for viewing and managing a sub account's Zoom Rooms information. Its Digital Signage APIs add, update and delete content folders and library playlists, update and delete content items, add a digital signage URL and update E911 digital signage.

**Result.**

| Feature | Scope |
|---|---|
| Webinar summaries | `report:read:admin` |
| Room and signage display | `room:read:admin` |
| Sub account signage editing | `room:master` |